The `daily-production-report` skill in the Claude for Manufacturing plugin has a fallback for when its lockout script, `pulse_compute.py`, cannot run or fails. It tells Claude to build both lists, *The lockout list* and *Down or under repair*, from all the records. Claude then writes: "Follow your plant's lockout procedure before anyone works on a machine. This is not a safety assessment, and a machine this report does not name is not cleared."